**Q: With hundreds of tools available, I assume the Unreal Engine Skills plugin looks up what a tool expects before calling it. Is that how it works?**

Yes. Unreal Engine Skills, the Claude Code plugin that controls Unreal Editor over the Model Context Protocol (MCP), follows what its marketplace listing calls a three-step discover-and-dispatch workflow. First, it lists the toolsets that are available. Second, it describes their schemas. Only in the third step does it invoke a tool, and it does so with validated arguments. The two discovery steps therefore come before dispatch. The tools in question, hundreds of them across 30+ toolsets, are exposed through Unreal's ToolsetRegistry.